An inventory assistant for a furniture warehouse launches a stock reconciliation that takes several minutes. The application has already told Claude that the job is running, and the developer now needs to hand over the outcome. Pasting it into a plain chat message was the first idea.

Async tools on the Claude Messages API have a proper slot for this, called a late result. After the first `tool_result` with `status: "running"`, add a second `tool_result` block to the next `user` message, carrying the `tool_use_id` of the earlier call:

```json
{
  "type": "tool_result",
  "tool_use_id": "toolu_01",
  "content": "Job 12 has finished. 3 items have mismatched counts."
}
```

The ID ties the output to the call that started the work. This block is the final result, and a final result doesn't need a `status` field, so it has none.